**On-call runbook: workflow runs stopped making progress near the spending cap**

Scope: Claude Managed Agents sessions (beta) with a budget and dynamic workflow runs, the multi-thread jobs an agent starts within its session.

1. **Know what happened.** Model requests made by runs draw on the session's usage and budget. Hitting the budget pauses every open run without closing it, and each run not already idle emits `workflow_run.status_idle`.

2. **Confirm the cause.** That event gives no reason. Read the session's `stop_reason`; `budget_reached` settles it. If it says `requires_action`, search for a `session.thread_status_idle` with `stop_reason` `budget_reached` from any of the session's threads, or hold `usage.list_cost` against the budget.

3. **Don't interrupt.** A `user.interrupt` during the pause ends no run, and no second `workflow_run.status_idle` follows, because the runs are paused already.

4. **Apply the matching fix.** Budget-paused runs resume when you raise or remove the budget. Runs paused by your own interrupt need a `user.message` asking the agent to resume them; a budget change can't be trusted to do it. That message returns 400 while the session is `idle` with `budget_reached`, so change the budget first.

5. **Verify.** Expect `workflow_run.status_running` from each budget-paused run, including one with no thread at work. The session should report `running` unless a call waits on your client.

6. **If nothing restarts.** When the session reported `budget_reached` but no run, thread or unread ending notice paused at the budget was still waiting, the update starts nothing. You get a fresh `session.status_idle` without `budget_reached`. A notice held by your interrupt doesn't count as waiting.

**Urgency:** the pause might not stop a run's lifetime (24 hours by default) from passing. A run left paused can end with `timeout_error`.